`scripts/render_all.sh` is the script with which the `k12-lesson-plan-creation` skill, from the GitHub repository anthropics/k12-teacher-skills, produces its Word documents. A single command renders all of them, and the skill has Claude run it in the same turn. It takes the lesson file `lesson.json` and the output directory `$OUTPUT_DIR` as arguments:

```bash
bash scripts/render_all.sh lesson.json "$OUTPUT_DIR"
```